**`tool_result.content` is text-only when the caller is code**

`content`, inside a `tool_result` block, carries what a tool returned. When the block answers a programmatic tool call on the Claude API, meaning a call made by Claude's code in the code execution container, two forms are accepted: a string, or `text` blocks. Image blocks are rejected, document blocks are rejected, and so is every other content block type. The rule covers each such `tool_result` in the reply. Programmatic tool calling needs code execution tool version `code_execution_20260120` or later.

```json
{
  "type": "tool_result",
  "tool_use_id": "toolu_01",
  "content": "[{\"customer_id\": \"C1\", \"revenue\": 45000}]"
}
```